Each morning, a support team lead scrolls through the overnight messages in several Slack channels before stand-up. He set a phone alarm to remind himself to paste them into Claude, and he forgets about half the time.

A scheduled task replaces the alarm. In the unified Claude experience, where chat and Claude Cowork share one conversation, you can ask Claude to run a task on a schedule. Slack has to be connected first, in **Customize > Connectors**, or in **Plugins** or **Explore** if the sidebar shows one of those instead. Then he writes "Every weekday at 8 AM, summarize new messages in my team's Slack channels."

Claude runs the task each weekday morning and writes a new summary each time. Scheduled tasks can run in the cloud, so they keep going when his computer is off.